**Q: I've ended up with more than one Claude account tied to the same email, and I'm about to write to support to get one deleted. Is giving them my email address enough?**

The email address alone isn't enough. When multiple Claude accounts are associated with the same email address, you need to specify which accounts you want deleted when you contact Anthropic's support team. Say clearly whether you mean one account, several or all of them, and identify each one. Be careful with that choice, because deleting a Claude account is permanent: you lose access to its conversations, projects and account information, and it can't be recovered. Export anything you want to keep on web or desktop first.